A safety analysis that would have taken 200 human days was finished in a single day, by the account of a customer in the nuclear field. The customer attributed the result to the capabilities and security it gets between Anthropic and Azure. This claim appeared among the customer statements published when Anthropic announced general availability of Claude in Microsoft Foundry.